# Review thread: networking for a docs-sync agent's environment

A teammate proposed a new environment for a Claude Managed Agents agent. An environment is the reusable sandbox configuration in which an agent's tools run. The agent installs a Markdown linter, reads two vendor documentation sites with `web_fetch`, and posts summaries through a Slack MCP server. The proposal left networking unset. These are the reviewer's comments.

**Comment 1.** Before we add anything, did you look at the environments we already have? Environments are shared across agents, and an existing one may already suit this job.

**Comment 2.** If we do create one, state the networking mode in the config. We shouldn't rely on whatever the API defaults to.

**Comment 3.** You suggested `unrestricted` in the description. That mode is for agents that must reach hosts nobody can list in advance. We can name both documentation sites today, so `limited` is the right pick.

**Comment 4.** Under `limited`, each need has its own setting:

| Need | Setting |
|---|---|
| Install the linter | `allow_package_managers: true` |
| Reach the Slack MCP server | `allow_mcp_servers: true` |
| Read the two sites | both hosts in `allowed_hosts` |

**Comment 5.** Skipping the second row breaks session creation. The agent declares an MCP server, so the request fails with a 400 that names the blocked hosts. If you would rather not set the flag, listing every MCP server domain in `allowed_hosts` also works.

**Comment 6.** Skipping the third row shows up in the tool results. When `allowed_hosts` lists no hosts, `web_fetch` and `web_search` return no page or search result, even with the tools enabled. Keep in mind that a host added there is also opened to the sandbox.